Seeing which API keys are currently active in one workspace takes a single Claude Admin API call with two filters, one for status and one for the workspace. The keys that come back can be reported by `id`, `name`, and `status`, and keys scoped to the whole organization are absent from a workspace-filtered result. The Python method is `client.organization.api_keys.list`.

```python
client = anthropic.Anthropic()

for api_key in client.organization.api_keys.list(
    limit=10,
    status="active",
    workspace_id="wrkspc_01JwQvzr7rXLA5AGx3HKfFUJ",
):
    print(api_key.name, api_key.id, api_key.status)
```